Ben, a hobbyist building a home automation dashboard, sets a fixed monthly budget and pays only for Claude Pro. When he reaches his limit, Claude Code offers to let him continue with API credits, and he isn't sure whether saying yes costs extra.

It does. Claude Code can present Pro, Max, and Ultra subscribers with the choice to keep going through API credits. Accepting means that usage is billed at standard API rates, which are distinct from plan pricing. If auto-reload is on in his Claude Console account, more credits are also added automatically when the balance runs low.

To stay strictly inside his plan allocation, Ben declines the API credit option when it appears and waits for his usage period to reset before using Claude Code again. Running `/status` in Claude Code shows his remaining allocation.